`/explore-data`, the dataset profiling skill in the data analyst plugin of Anthropic's knowledge-work-plugins repository, defines a fixed report layout. The report is titled with the table name and has four sections, shown here with the skill's sample values:

```
## Data Profile: [table_name]

### Overview
- Rows: 2,340,891
- Columns: 23 (8 dimensions, 6 metrics, 4 dates, 5 IDs)
- Date range: 2021-03-15 to 2024-01-22

### Column Details
[summary table]

### Data Quality Issues
[flagged issues with severity]

### Recommended Explorations
[numbered list of suggested follow-up analyses]
```

The Overview gives the row count, the column count broken down by type, and the date range.